**What should go in my prompt when I ask Claude Cowork to build a deck from Slack, Drive and my files?**

Cover three things. First, state the decision that the deck has to support. Second, lay out the path through your tools: where Claude starts and which trail it follows outward. Third, name the deliverables you expect back.

Claude Academy's board-meeting example does all three. It anchors on whether a platform consolidation bet is paying off despite churn, and it starts Claude at a Q3 project tracker in local files. It then closes with this request:

> Create a PowerPoint deck (12–15 slides) with speaker notes, an Excel data appendix, and a two-page Word brief. Make an argument, not a summary.